While tidying credentials at a solar installer, a platform engineer counts more keys than the team uses. His report treats every listed key as able to read organization settings, and the list includes some shut off long ago.

The report draws on `api_keys` in the Compliance API's effective organization settings response (`GET /v1/compliance/organizations/{org_uuid}/settings`), which keeps such entries on purpose. Deactivated Compliance Access Keys stay listed with `is_active: false`, so that earlier access can be reviewed. Keys whose only scope is the retired `read:compliance_org_settings` stay too, for audit and cleanup visibility, even though that scope grants nothing now.

Being listed is therefore no proof of working access. He splits the report using two fields: entries with `is_active: false` go under past access, and entries whose `scopes` contain only `read:compliance_org_settings` go on the cleanup list.